One line in a Python report for a dental supply distributor looks harmless: it fills in `False` for any Claude setting it can't find. The weekly summary now tells managers that several features are switched off.

In the Compliance API's effective organization settings response (`GET /v1/compliance/organizations/{org_uuid}/settings`), an absent row doesn't mean "off". It means "not controllable by this organization's administrators". A setting is omitted when Anthropic policy controls it or when it isn't available to that organization, so different linked organizations can return different sets of rows.

The report needs a separate outcome for absence. Here `body` is the parsed JSON response:

```python
rows = {row["name"]: row["value"] for row in body["settings"]}
if "content_redaction_enabled" in rows:
    status = rows["content_redaction_enabled"]
else:
    status = "not controllable by this organization's administrators"
```

Only a row that is present with `false` should be shown as disabled.